**Slash commands dialog in the Claude Code VS Code extension**

The Slash commands dialog in the new look of Claude Code's VS Code extension was improved in version 2.1.336, released December 3, 2026. Every command in the dialog was given a statement of what it does. The `/skills` command was changed to list skills first, and `/help` was made to open the dialog. These changes were reported for the new look only.